A freelance illustrator has a nagging sense that money is leaking somewhere, but her spending is split across a few accounts and she never reads the statements line by line.

In Personal Finance in Claude, which Anthropic began rolling out in beta in November 2026, she can ask whether anything looks off. Claude then reads across every account she has connected and can point to items that are easy to miss: charges that hit twice, unexpected fees, or a bill that has crept up all year. The search covers only connected accounts, so a card she leaves unlinked isn't included. Claude's access is read-only and its answers can contain mistakes, so she can ask which transactions lie behind a finding and confirm important figures with her bank.